**Is the bash tool's token overhead already part of that automatic tool prompt, or do I add it separately? I run Claude Opus 4.8 and Claude Sonnet 4.6.**

Add it separately. The tool use system prompt is the per-model prompt that the Claude API includes whenever any tool is present, and the bash tool's definition adds input tokens on top of it. The definition costs 325 tokens on Claude 4.7 and later models and Claude Mythos Preview, and 244 tokens on Claude 4.6 and earlier models.

With `tool_choice` set to `auto`, Claude Opus 4.8 comes to 325 plus a 290-token system prompt, or 615 tokens. Claude Sonnet 4.6 comes to 244 plus 497, or 741 tokens. Command output, error messages and large file contents add more.